`Content-Type`, `x-api-key` and `anthropic-version` are the three headers that a basic raw HTTP request to the Claude API carries. The first declares the body as `application/json`, the second holds the API key, and the third selects API version `2026-10-21`. A cURL call to the Messages endpoint shows them together:

```bash
curl https://api.anthropic.com/v1/messages \
  -H "Content-Type: application/json" \
  -H "x-api-key: $ANTHROPIC_API_KEY" \
  -H "anthropic-version: 2026-10-21" \
  -d '{
    "model": "claude-opus-5-6",
    "max_tokens": 16000,
    "messages": [
      {"role": "user", "content": "What is the capital of France?"}
    ]
  }'
```

Beta features and keys scoped to the whole organization each call for one further header.